**MIND and Claude: what does it pick up?**

*Short version, please. We run MIND. What does its Claude integration give us?*

MIND, from Mind Security Inc, integrates with the Claude Compliance API, the interface that security platforms use to monitor Claude activity. It does three things: it discovers Claude usage across the organization, correlates that usage with user identities, and classifies the data shared in chats and files. Your security team can then detect data risk in Claude alongside SaaS, endpoint, and GenAI activity. Keep in mind that the Compliance API provides conversation content, such as chats and uploaded files, for Claude Enterprise; for Claude Platform it provides activity feed events and no prompts or model responses.